Three requirements point an organization away from buying Claude Enterprise online: paying through invoicing, having dedicated customer success management, and paying in a non-USD currency. The online self-serve plan takes USD only, by card or ACH bank transfer. A company whose finance team must pay in another currency, for instance, should contact Anthropic's Sales team. The plan that Sales arranges, with a minimum of 50 seats, is the sales-assisted Enterprise plan.